A security-relevant feature can be defeated in three ways by how options are set: it may never run, its check may execute but be made trivially true (running vacuously), or an alternate path may bypass it. When an assignment of at least two options causes this, and not one of them is a self-describing disable switch for that feature, the Claude Security plugin's Configuration Interaction Audit for Claude Code files it under its first finding class, implicit disabling combinations.